**A near-term timestamp on a container that lasts 30 days**

A developer inspecting a Claude API response may notice a container timestamp that looks much closer than the 30 days a code execution container lives. Both are consistent. The hard limit runs for 30 days from creation, and within that window a request with the container ID restores a checkpointed container. The nearer time is `expires_at`, a field of the response's `container` object, which holds a shorter rolling value and says nothing about when the 30 days end.